# Decision guide: reusing a Claude in Chrome cleanup prompt

Claude in Chrome is a browser extension available to all paid plan users, who install it and sign in with their Claude account. After a prompt such as a Gmail cleanup produces good results, there are three ways to avoid typing it again.

| Your situation | What to use | How |
|---|---|---|
| You want to start the cleanup yourself when it suits you | A skill | Ask Claude to save the prompt as a skill, then type "/" next time to select it |
| You still have the classic side panel | A shortcut | Click the shortcut icon below the prompt |
| You want the cleanup to run on a schedule | A scheduled task | Create it in Claude Desktop |

For runs that you start yourself, pinning the extension to the Chrome toolbar keeps it close at hand.

**The scheduled option has more requirements.** Open Claude Desktop and create a scheduled task with the same prompt, adding one line that asks Claude to use Claude in Chrome. Set the task to require your computer. It will work only while the computer is awake and both Claude Desktop and Chrome are open, so pick a time when those conditions hold.

**Decide on approvals as well.** Claude does not always ask before clicking "send," "publish," "post," "submit" or a similar action button. Whether it asks depends on your request and on your permission mode. If you want to review actions such as sending emails, posting to social media, submitting forms or messaging others on your behalf, write that into the prompt you reuse. Consider switching the mode to Manually approve, which the classic side panel calls Ask before acting.